**Q: Hey all, I'm adding Claude to a Ruby service and want a cheat sheet of errors for the team wiki. Do I just put `Anthropic::` in front of each class name?**

Use the longer prefix `Anthropic::Errors::`. The Anthropic Ruby SDK keeps its exception classes in a dedicated errors namespace, so the correct form is `Anthropic::Errors::RateLimitError`, not a bare `Anthropic::RateLimitError`.

For your wiki, the Claude API statuses map like this within that namespace:

| Condition | Class |
|---|---|
| 400 | `BadRequestError` |
| 401 | `AuthenticationError` |
| 403 | `PermissionDeniedError` |
| 404 | `NotFoundError` |
| 422 | `UnprocessableEntityError` |
| 429 | `RateLimitError` |
| >=500 | `InternalServerError` |
| network | `APIConnectionError` |

The base classes are `APIStatusError` and `APIError`, which take the same `Anthropic::Errors::` prefix.